Rafael manages accounts at a nonprofit with a Claude Team plan and a Claude Console organization that was merged with the Team plan's parent organization, the entity that stores shared single sign-on (SSO) settings. Company login now works, and he wants to know what choices he has for getting staff into each organization.

After SSO is configured, Claude offers three provisioning methods. Invite only and JIT provisioning are available to Team plan, Enterprise plan and Console organizations. SCIM provisioning is available only to Enterprise plan organizations and eligible Console organizations, not to Team plans. A Console organization merged with a Team plan's parent organization doesn't have access to SCIM either. For both of Rafael's organizations, the choice is therefore between Invite only and JIT.